**If my allow list names a domain the org has blocked, is it silently dropped?**

I expected the Claude API to just skip that entry and search the rest.

It doesn't skip it. The whole request is rejected. Domain restrictions in a request and those your organization configures in the Claude Console apply together. Suppose your organization blocks `example.com` and you send this:

```json
{
  "type": "web_search_20250305",
  "name": "web_search",
  "allowed_domains": ["example.com", "docs.python.org"]
}
```

The API answers with a `400` error, and the message names the entries that conflict, which in this case means `example.com`. Remove those entries from `allowed_domains` and resend. A related rule covers organization-level allowed lists: the request's `allowed_domains` must stay within that list, or the API returns a validation error.